**Q: I'm new to the Small Business plugin from Anthropic. If there's no connector for the software I run my leads in, what choices am I meant to get during setup?**

Two choices, going by the Branch B pass criteria in the example file for `smb-onboard`, the plugin's onboarding skill (GitHub repository anthropics/knowledge-work-plugins). Claude is required to offer a connection through Zapier and also a fallback in which you export your data as a CSV, each with a one-line trade-off. It must not pitch a competing tool. In the sample, an owner on Pipedrive hears that Zapier takes about ten minutes of setup and lets lead scoring and drafted follow-ups work from inside Pipedrive, while the CSV route means exporting leads whenever a call list is wanted.